**Can `--repository-folder` point at a folder inside the base folder on a Claude Code self-hosted runner?**

For most folders there, yes, provided the runner is at `--capacity 1`. The `--repository-folder` option names the folder that sessions use for a repository, and Claude Code 2.1.329 changed it to accept most folders located in the base folder.

Two limits come with the change. With capacity above 1, a repository folder inside the base folder stops the runner's start-up. And when a session for another repository overlaps such a folder, that session is refused.